Claude as a sign-in option is something the author of an MCP connector can add for the product behind the connector. With it in place, people can sign up for the author's product using their Claude account. The sign-up happens while they are connecting the connector, so a person who is new to the product can join during the connection step.